Students halfway through a chemistry lab simulator can't send another message. The app runs on `claude-opus-5-5`, and the Claude API rejects their chats because a thinking block is "bound to a different conversation". The developer needs the exact request change that unblocks them.

Send this beta header:

```text
anthropic-beta: thinking-binding-controls-2026-08-01
```

Then set the `thinking` parameter, with `type` as `"adaptive"`:

```json
{
  "thinking": {
    "type": "adaptive",
    "block_binding": {
      "prefix_mismatch_behavior": "drop_block"
    }
  }
}
```

The API now discards thinking blocks whose preceding content changed, instead of refusing the request. Include both pieces on each later request in the conversation, and expect that dropping can raise costs and affect quality and latency.

This setting isn't the route in two cases. When the requests turn thinking off, or when the change was removing a secret, personal data or injected text, remove the thinking by hand.